# Troubleshooting: missing or lingering data in self-hosted Claude Managed Agents

These entries apply when you run the Claude Managed Agents server yourself.

**Symptom: agents and sessions are gone after a restart.**
Check whether a database is set up. The default is no database, and in that state the server holds agents, sessions, and session history in memory, which a restart erases. With a database set up, the server stores that data there.

**Symptom: vault credential secrets are still in the database after you added a secret manager.**
This is expected. Once a secret manager is configured, the secret of each new vault credential goes there instead of to the database. Secrets that the server stored before the change remain in the database.

**Symptom: the database lists a file, but its contents aren't in the database.**
With the Files API turned on, storage is split. The database has the file's name, size, and owner. The contents are in your file store, which is either a bucket or a directory, so look there.

**Symptom: old archived sessions never disappear.**
Age doesn't trigger deletion, whether a session is archived or not. Sessions and their history remain in the database until you delete them.

**Symptom: a delete request for a session is refused.**
Check whether the session is running, because the server can refuse a delete during that time.

**Symptom: a deleted session's ID is still stored.**
A delete through the API removes the session and its history from the database, but the server retains the session's ID.